**Computing `content_sha256` locally**

`content_sha256` is the hash of a memory's text in a Claude API memory store (beta), and a client can calculate it without asking the server. It equals the SHA-256 of the UTF-8 content bytes, because the server applies no normalization to content. The result, written as 64 lowercase hexadecimal characters, can serve as the expected value in the `precondition` of an Update a Memory request. That precondition uses `type: "content_sha256"`, and the request fails with HTTP 409 if the condition fails.